CrowdStrike built an integration with the Claude Compliance API that brings Claude activity into the Falcon platform. It delivers real-time visibility, detection, and automated response through Falcon Next-Gen SIEM and CrowdStrike's Agentic SOAR. Extending protection with Falcon AIDR and Falcon Shield, to continuously detect, govern, and secure AI usage at scale, is a future addition. The Compliance API is available to Claude Enterprise plans and Claude Platform customers.